**Limitations of the Zoom GraphQL API beta**

The Zoom GraphQL API beta has four limitations, according to the GraphQL reference in the partner-built Zoom plugin for Claude. On coverage, not all REST endpoints are available. On stability, features may change. Access requires explicit beta signup, which is at https://beta.zoom.us/key/GRAPHQL. The fourth concerns documentation, which is less comprehensive than that for Zoom's REST API.